**Q: Patent side of `/ip-legal:infringement-triage`: what's covered?**

For patent matters, the infringement-triage skill in claude-for-legal's ip-legal plugin calls for a claim-chart first pass, and it routes that pass to the output structure of the `fto-triage` skill (FTO stands for freedom to operate). Three groups of issues are covered. The first is literal infringement together with DOE, the doctrine of equivalents. The second is indirect and divided infringement. The third is invalidity defenses to consider. As with the other rights, the skill tells Claude to flag which way the factors cut without concluding. It also warns that acting on a triage without attorney review can, for patents, put a company on the wrong side of treble damages.